Zoom QSS (Quality of Service Subscription), Zoom's near real-time quality telemetry feed, has a short list of prerequisites in the partner-built Zoom plugin for Claude. The Zoom account must be a Business or Enterprise account, the QSS add-on subscription must be in place, and a webhook endpoint must be configured. An internal dashboard system also appears on the list, marked as recommended.